Teach is one of three settings on the pedagogy dial in Anthropic's legal-clinic plugin, the control for how much the skills do on students' behalf. In Teach, the skill does not produce work product. Students write the draft, while the skill asks Socratic questions and gives feedback, and it shows a model only after two attempts. The cold-start interview describes Teach as the slowest and most pedagogical option, good for clinics where learning is the primary goal.